**Plugin skill namespacing in the Claude Agent SDK**

Namespacing is the naming rule that the Claude Agent SDK applies to skills that come from a plugin. A plugin is a local directory that extends Claude Code with skills, agents, hooks and MCP servers. Each of its skills automatically receives the plugin's name as a prefix, separated by a colon, to avoid conflicts between names. A skill called `greet` inside a plugin named `my-plugin` is therefore known as `my-plugin:greet`. The prefixed name is what appears in the `skills` list of the session's init message, in both TypeScript and Python.